`.effort(...)` in the Claude API Java SDK is a method of `OutputConfig.builder()`, not of `MessageCreateParams.Builder`. It takes an `OutputConfig.Effort` value, the level used for cost-quality control, and the finished `OutputConfig` is attached to the request through `.outputConfig(...)`. The class lives in the `com.anthropic.models.messages` package.

```java
import com.anthropic.models.messages.OutputConfig;

MessageCreateParams params = MessageCreateParams.builder()
    .model("claude-opus-5-6")
    .maxTokens(16000L)
    .outputConfig(OutputConfig.builder().effort(OutputConfig.Effort.HIGH).build())
    .addUserMessage("Explain this stack trace.")
    .build();
```